AWS offers Resumable Messages, the feature for resuming a paused Claude turn, through three platforms, all in beta:

- Amazon Bedrock: not available in AWS GovCloud.
- Amazon Bedrock (bedrock-runtime): available through InvokeModel only, not through Converse, and not available in AWS GovCloud.
- Claude Platform on AWS: available in beta.

The InvokeModel requirement is specific to bedrock-runtime, while the GovCloud exclusion covers both Bedrock entries.